A postdoc opens the folder left by a multi-hour proof attempt and finds dozens of files. He wants to know which ones fed the first written proof.

In the proof-draft step of the math-proof plugin's `siege` skill for Claude Code, the judge sub-agent that writes the proof is given these files, where DIR is the run directory:

- `DIR/problem.md`, the problem
- `DIR/notes.md`, the running notes
- `DIR/summary.md`, the running summary
- `DIR/ledger.md`, the claims ledger
- `DIR/round{R}_q*.answer.md`, the round results, indexed in `DIR/index.md`
- `DIR/extra_q*.answer.md`, the answers to extra queries

The judge is told to read the problem, notes, summary, ledger and the final round's results first. The final round's results are the newest answer files marked answered and not DEGENERATE in the index. Earlier rounds' result files and the extra answers are there to consult by name.